Notability, maker of the Notability note-taking app, uses Claude Code and Claude Enterprise internally in addition to its student-facing product. The company applies them to shipping projects faster, creating advanced UX flows and building internal dashboards that measure the impact of a campaign or release. Chief Product Officer Marc Provost said, "What used to live in one person's head or a buried Slack thread now lives in one place that Claude reads and writes as naturally as we do."